**We've been on Zoom's REST API for years. My understanding is that anything we can get from REST is also exposed through Zoom GraphQL, so we could move everything over. Correct?**

No, that belief is mistaken according to the GraphQL guidance in the Zoom plugin for Claude, found in the anthropics/knowledge-work-plugins repository. The guidance says to treat GraphQL as an alternative query surface, meaning another way of asking Zoom for data, and it warns plainly: "Not all REST resources are available." A plan to move every call over therefore assumes coverage that the plugin says is not complete. Check whether each resource you depend on is available in GraphQL before you rewrite the REST call that fetches it.